**A slow or failing credential script in Claude Code**

A timer warning in the Claude Code prompt bar means that the script supplying your API key has run past 10 seconds. Seeing it often is a reason to look for ways to speed the script up. The message `Your apiKeyHelper script is failing` signals a harder problem: the script produced no output, timed out, or ended in an error, and requests fail with that text within three attempts. Both come from the custom shell script configured in the `apiKeyHelper` setting.